**I'm new to skills. I copied a skill folder into place and Claude Code doesn't offer it at all. The folder is called `deploy<prod>`. Could the name matter?**

It does matter. Claude Code 2.1.299 (October 14, 2026) changed how skills and commands load: one whose file or folder name contains `<` or `>` is not offered until you rename it. The same applies to names with hidden, direction-changing or blank-like characters, which are harder to spot because you may not see them on screen.

Rename the folder to something without those characters, such as `deploy-prod`. Look at the skill's `name:` value too, because Claude Code ignores a `name:` that contains any of these characters.